A folder of secrets lands on the host that runs a pest-control company's visit-planning agents: a client certificate, its private key, and an OAuth client secret. The developer starts copying their contents into the YAML. Credentials never go in the settings file of a self-hosted Claude Managed Agents server. For short-lived gateway tokens (`inference.credentials.supplier: oauth_exchange`), the file holds paths that point to them.

Each authentication type requires its own path. Under `inference.credentials.assertion.auth`, which covers the callback that returns signed assertions, `mtls` needs `cert_file` and `key_file`, and `bearer_file` needs `token_file`. For the OAuth token endpoint, `client_secret_basic` or `client_secret_post` needs `inference.credentials.exchange.auth.secret_file`.

```yaml
inference:
  credentials:
    assertion:
      auth:
        type: mtls
        cert_file: /etc/cma/client.crt
        key_file: /etc/cma/client.key
    exchange:
      client_id: visit-planner
      auth:
        type: client_secret_post
        secret_file: /etc/cma/oauth-secret
```

The `client_id` appears because `exchange.auth` requires it.